The skill-focused plugin is one of the common patterns in the plugin-structure skill from Anthropic's plugin-dev plugin. It describes a Claude Code plugin that provides only skills. The layout consists of the manifest at `.claude-plugin/plugin.json` and a `skills/` directory in which every skill has its own subdirectory containing its own `SKILL.md` file. The example plugin, `my-plugin/`, holds two such subdirectories, named `skill-one/` and `skill-two/`.